`onboard.py:_wait_for_download_port` prompts the user for the download-mode button sequence during the FLASH stage of m5-onboard, a skill in Anthropic's cwc-makers plugin. The user presses and holds BtnG0, briefly presses BtnRST, releases BtnRST first, keeps holding BtnG0 for about 1 more second and then releases BtnG0. The screen should be fully dark. A reboot into the UIFlow firmware instead means BtnG0 was released too early. On the M5Stack Cardputer-Adv, both buttons are small, flush-mounted and on the back of the device.